For Managed Agents, API tracing is the OpenTelemetry mechanism that follows the agent's own work. Two examples of that work are the model requests the agent makes during a session and the tools that the API runs on the agent's behalf. Tools that run elsewhere are an exception: in a self-hosted sandbox, your sandbox executes the tools, so their spans come from the environment worker in the Python, TypeScript, or Go Anthropic SDK rather than from the API.